**Q: My MCP prompt takes a table name as an argument. Can the server suggest valid names from what's been typed so far, and is it worth building?**

It can, through MCP completion, which offers autocomplete for the arguments of registered prompts or resource templates. In TypeScript, wrap the argument in `registerPrompt`'s `argsSchema` with `completable`, supplying an async function that takes the partial text and returns matching values:

```typescript
server.registerPrompt("query", {
  argsSchema: {
    table: completable(z.string(), async (partial) => tables.filter(t => t.startsWith(partial))),
  },
}, ...);
```

Whether it's worthwhile depends on how many tables there are. The server-capabilities reference of the `build-mcp-server` skill, in Anthropic's `mcp-server-dev` plugin, rates completion low priority unless your prompts have many valid values.